A physiotherapist preparing a talk for colleagues wanted to know what published research said about a stretching routine, and she wanted findings from papers that had passed peer review rather than blog posts or opinion pieces. She already used Claude and wondered whether something could be added to it for searching the scientific literature.

Consensus is a plugin listed in the Claude marketplace that fits this need. It provides the Consensus MCP server, which offers AI-powered search across peer-reviewed scientific research papers. Peer-reviewed papers are exactly the material she wants to draw on, and they are what this search covers.

To get it, she can open the listing at claude.com/marketplace/plugins/consensus and select the "Add to Claude" link, which opens in a new tab.